**Q: We approved a connector last week and I'd like to tell the people that approval covered. Can I get only those members, without the earlier and later requests?**

Filter on the decision's ID. Each decision on a connector request has a `resolution_id`, prefixed `rsln_`, and every request that the decision answered carries that same value. So call List Connector Request Requesters (`GET /v1/organizations/connector_requests/{directory_connector_id}/requesters`) with the `resolution_ids[]` query parameter set to that ID, and the response is limited to the requests it answered. You can pass up to 100 `resolution_id` values in one call.

The list includes only current members, so anyone who has since left the organization won't be in it. The endpoint belongs to the beta Connectors API for Claude Enterprise organizations and needs the header `anthropic-beta: ce-connectors-2026-09-16`.